Lucía's team adopted an MCP server, a provider of extra tools for Claude Code, that a partner company built on protocol revision 2026-07-28. On her machine, the `/mcp` panel shows the status `tools fetch failed` for it. She hasn't updated Claude Code in a while and has been rereading her config for typos.

An older Claude Code version can produce this status. Before v2.1.302, `/mcp` showed `tools fetch failed` for a server using protocol revision 2026-07-28 when its replies left out `resultType`, `ttlMs`, or `cacheScope`. Omitting any one of those three fields was enough to trigger it.

If Lucía is on a version earlier than v2.1.302 and a server shows that status, the step to take is updating Claude Code.